**Q: Reviewing a colleague's Zoom Whiteboard code. They wrote `/whiteboards/{whiteboardId}/collaborator` with no "s". That's actually the correct path, isn't it?**

Yes. For collaborators on a whiteboard, the Zoom Whiteboard API uses the singular `collaborator`, according to the Whiteboard reference in the partner-built Zoom plugin for Claude. Its Collaborator tag has four operations:

```
GET    /whiteboards/{whiteboardId}/collaborator
PATCH  /whiteboards/{whiteboardId}/collaborator
POST   /whiteboards/{whiteboardId}/collaborator
DELETE /whiteboards/{whiteboardId}/collaborator/{collaboratorId}
```

GET returns the whiteboard's collaborators, and PATCH updates them. POST, with the operation ID `AddAWhiteboardCollaborator`, shares the whiteboard to new users or team chat channels. DELETE removes a collaborator, and it is the one call of the four that adds `{collaboratorId}` to the path.